Validation keeps rejecting Marek's language server entry in his Claude Code plugin. He wrote `"command": "gopls serve"`, listed the extension as `"go"`, and added a `"note"` key as a reminder to himself.

All three break the rules for a server config under `lspServers` in `.claude-plugin/plugin.json`. The config is a strict object, so an unknown key such as `note` fails validation. Two fields are required. `command` is the language server binary; it can't contain spaces unless the value starts with `/`, so arguments belong in `args`. `extensionToLanguage` maps file extensions to LSP (Language Server Protocol) language IDs, needs at least one entry, and uses keys that begin with a dot.

```json
{
  "lspServers": {
    "go": {
      "command": "gopls",
      "args": ["serve"],
      "extensionToLanguage": { ".go": "go" }
    }
  }
}
```